**`types` and its spellings across curl, the CLI and SDKs**

`types` narrows a listing of a session's past events in Claude Managed Agents (beta) to the event types you name, one entry per type. It's written `types[]` in curl, `--type` in the CLI, and `Types` in C# and Go. Use it after reconnecting to catch up on workflow runs (executions of agent-written programs that run many agents). The event stream has no replay, so a fresh connection delivers only events emitted after it opened.